**The `/permissions` dialog and auto mode in Claude Code**

Besides handling allow, ask, and deny rules for tools, the dialog that `/permissions` opens in Claude Code has two functions related to auto mode. You can review recent auto mode denials there. You can also go to the tab labeled **Auto mode**, where the auto mode classifier rules can be viewed and edited. The alias `/allowed-tools` opens the same dialog.